The refusal code `user_profile_billing_not_authorized` may greet the very first Claude API request that you bill to a customer who has just linked. In Linked billing (beta), a connection is the link between the customer's Claude organization and your user profile for them, and a new one can take about 10 seconds after the code exchange to start working. If the refusal arrives inside those 10 seconds, wait for them to pass and send the request again. A refusal that continues afterward needs troubleshooting.